**Worked example: a bakery owner plans her first week with Claude**

Consider a hypothetical owner of a small bakery who wants help with her books and with promotional material. Those are the kinds of work, managing finances and developing marketing materials, that Claude Academy's collection "Claude for small business" has in view; its resources are designed to help a business get the most out of AI.

She begins with "AI Fluency for small businesses". That resource takes the 4D Framework (Delegation, Description, Discernment, Diligence) and applies it to ordinary business tasks like research, customer data, and operations, with attention to keeping the work true to the company's mission and values. For her, research might mean comparing flour suppliers, and operations might mean the weekly production schedule.

Next she installs the Claude for Small Business plugin. Because the plugin can be customized, she adjusts it so that it is tailored to her bakery.

The plugin's workflows line up with three items on her calendar. She needs to plan payroll for her counter staff, she needs to close the month, and she would like a Monday brief. To understand these workflows, she opens "Using Claude for your small business", which goes through exactly those three from the Small Business plugin and shows, step by step, what Claude does in each.

Before running payroll planning herself, she has therefore seen each stage of that workflow explained.